# Who can fix it? Routing Compliance API failures to the right person

Some Compliance API (`/v1/compliance/*`) errors are solved in your own code, some need a project's owner, and some need Anthropic.

**You, by checking an ID.** A 404 `not_found_error` saying that the named organization "does not exist or the requester is not authorized to access it", or saying `Role not found.` or `Group not found.`, means the `org_uuid`, `role_id` or `group_id` in the path is not readable by your key. Roles and groups get deleted, and organizations get unlinked from the parent tree. Look for the ID in the matching list endpoint and in recent Activity Feed entries.

**You first, then Anthropic.** `GET /v1/compliance/organizations/{organization_id}/settings` answers "not found in this organization's hierarchy" when the key does not cover the ID, when the ID is not a valid UUID, and when the endpoint is not enabled for your parent organization. The shared wording is intentional and keeps the 404 from revealing whether an organization exists. Confirm the ID with List organizations. A confirmed ID that still returns 404 means the endpoint is not enabled, so contact your Anthropic representative.

**The project owner.** When a thread connected to the owner's computer blocks a project delete in the new projects experience with a 409, the owner can disconnect the computer from the thread in Claude, resolve the thread, or delete it, and you then resend. In most cases the owner can delete the project in Claude instead, which can also leave some sessions. If both routes fail, go to your representative with the `request-id` header.

**Your Anthropic representative.** More throughput than 600 requests per minute takes a request to them. Extra keys do not help, since Compliance Access Keys and linked organizations' Admin API keys share the parent organization's budget across all endpoints.